Fatima handles communications for a university and is planning an automated announcement feed in Zoom chat. Some notices are long, some come with video files, and she hopes to put 12,000 students in one channel. Before anything is built, she wants to know what will fit.

The `build-zoom-team-chat-app` skill of the Zoom plugin, in Anthropic's `knowledge-work-plugins` repository, lists four Zoom Team Chat limits:

| Limit | Value |
|---|---|
| Message length | 4,096 characters |
| File size | 512 MB |
| Members per channel | 10,000 |
| Channels per user | 500 |

By these figures, her 12,000 students exceed the 10,000-member cap, so a single channel won't hold them all. Each notice has to stay within 4,096 characters, and each file within 512 MB. A single user is limited to 500 channels.